A technical writer named Owen is building an internal catalog of his company's agents on Amazon Bedrock. Before designing the columns, he asks what information a Terraform lookup can return about each one.

The `anthropic_beta_bedrock_agent` data source in the Anthropic Terraform provider (public beta) retrieves a Managed Agents agent on Amazon Bedrock and exposes sixteen read-only attributes, meaning values that he can read but not set:

- Identity and labels: `id`, `name`, `description`, `metadata` and `resource_arn`.
- History: `created_at`, `created_by`, `updated_at` and `archived_at`.
- Configuration: `model`, `system`, `tools`, `skills`, `mcp_servers`, `multiagent` and `execution_identity`.

```hcl
data "anthropic_beta_bedrock_agent" "entry" {
  agent_id = var.agent_id
}

output "agent_name" {
  value = data.anthropic_beta_bedrock_agent.entry.name
}
```

Here `name` is the human-readable name of the agent, and `metadata` is a Map of String with arbitrary key-value pairs. Owen can draw his columns from any of the sixteen.